The changelog in the new release's archive of self-hosted Claude Managed Agents is where you check for extra work needed to go back from each release. The documentation in that archive gives rollback steps for individual settings, so look up each setting that you added since the upgrade. Some, such as TLS for the egress gateway, have to be undone while the new release still runs. Record what you undo.